Carlos pastes a bug-report template into Claude Code and often presses Enter with the `FILL_ME_IN` placeholder still in it.

A Claude Code mod can stop such a prompt from being sent. Its `prompt.submit` hook, a function that runs when a prompt is submitted, returns `{ drop: 'the reason' }` without calling `next`:

```javascript
on('prompt.submit', async ($, e, next) => {
  if (e.text.includes('FILL_ME_IN')) return { drop: 'Fill in the template first' }
  return next(e)
})
```

Carlos gets his text back in the prompt input and sees `Prompt dropped by a hook:` followed by the reason. Some prompts still go through. A drop returned after `next(e)` has let the prompt through makes the hook fail. A hook that throws or times out before calling `next` is skipped, and stopping the prompt then takes a `.catch` handler. The JavaScript hook also doesn't run for the `/command` of a skill with `context: fork`.